**Q: I've got a key exported in my shell, another in `examples/retail/.env`, and a third in the repo-root `.env`. Which one do the commerce-agents demos use? And can I make them ignore all three?**

The shell's key wins. The examples in Anthropic's anthropics/commerce-agents repository take chat credentials from `ANTHROPIC_API_KEY` or `ANTHROPIC_AUTH_TOKEN`. The environment takes priority over `<vertical>/.env`, which in turn takes priority over the repo-root `.env`. When neither variable is set, the client credential chain is used.

To bypass all three keys, set `COMMERCE_DEMO_AUTH=sdk`. That skips the `.env` files and clears the key variables, so the client's credential chain is used. Running `run_demo.py --federated` sets it for you; otherwise it is unset by default. These variables are read in `demo_common/host.py`.